Zoom Rooms Tags is a group of Zoom API endpoints whose granular OAuth scopes all end in `:admin`; the Zoom plugin's scopes reference shows no `:master` variant for any of them. Four endpoints manage the tags themselves, covering listing, creating, editing and deleting:

```
List all Zoom Room Tags      zoom_rooms:read:list_tags:admin
Create a new Zoom Rooms Tag  zoom_rooms:write:tag:admin
Edit Tag                     zoom_rooms:update:tag:admin
Delete Tag                   zoom_rooms:delete:tag:admin
```